**Practice problems: reading Claude API errors in Go and Python**

**Problem 1 (Go SDK).** A function calls `client.Messages.New(ctx, params)`, gets a non-nil `err`, declares `var apierr *anthropic.Error`, and finds that `errors.As(err, &apierr)` returns false. Did the Claude API reject the request?

*Answer.* The error does not represent an API response. When the unwrap finds no `*anthropic.Error`, the failure happened at the transport level; a `*url.Error` that wraps a `*net.OpError` is one example. Code for this case belongs in the `else` branch of the `errors.As` check.

**Problem 2 (Go SDK).** This time `errors.As` returns true. Which expressions give the HTTP status and the request's ID?

*Answer.* `apierr.StatusCode` gives the status and `apierr.RequestID` gives the ID. Both are fields on `*anthropic.Error`, available once the unwrap succeeds.

**Problem 3 (Python SDK).** A chat backend should show "slow down" when it is rate limited and "service busy" when the API is overloaded. Write one handler for both, with no status numbers and no matching on message text.

*Answer.* Catch `anthropic.APIStatusError`, the exception for non-2xx responses, and branch on its error type string:

```python
try:
    msg = client.messages.create(...)
except anthropic.APIStatusError as e:
    if e.type == "rate_limit_error":
        print("slow down")
    elif e.type == "overloaded_error":
        print("service busy")
    else:
        raise
```

The first branch corresponds to HTTP 429 and the second to HTTP 529. An overload is temporary and can be retried. A 429 can be retried too, except when it comes from a monthly spend cap.

**Problem 4 (Python SDK).** What plays the role of Go's `else` branch in Python?

*Answer.* A separate `except anthropic.APIConnectionError as e:` clause handles a network failure that occurs before a response arrives.